**Why summed Claude Code session counts can be trusted**

Adding daily distinct counts together would double-count anything that appears on two days. Claude Code sessions essentially never cross from one UTC day into the next, so for them the sum of daily values matches the true number of distinct sessions in practice. The Claude Enterprise endpoint `GET /v1/organizations/analytics/users`, called with a `read:analytics` key, uses this sum for date-range requests (those with `starting_date`) and for aggregated rows. The result is reported in `claude_code_metrics.core_metrics.distinct_session_count`.